A patent-search firm runs hour-long prior-art hunts on Claude Managed Agents. An engineer wants attorneys to see how far a hunt has got, and spends a morning searching the agent's configuration for a place to put `"display": "updates"`.

There is no such place. A Managed Agents agent has no `thinking` field, so it has no display setting either. The value the engineer has in mind, `thinking.display: "updates"`, reveals progress updates, the short notes Claude writes between tool calls. That setting exists only on the Messages API, where it is in beta, needs the `thinking-display-updates-2026-08-18` beta on each request, and works with supported models such as Claude Fable 5.2 (`claude-fable-5-2`).

With Managed Agents, the way to follow an agent's progress is session events. The firm should build the attorneys' progress view on those events and leave the display setting to any code that calls the Messages API.